# How to pass an OAuth access token to an MCP server in the Python Agent SDK

Use these steps when an agent built with the Python Claude Agent SDK needs a remote MCP (Model Context Protocol) server that is protected by OAuth.

**1. Run the OAuth flow yourself.** OAuth 2.1 authorization is part of what the MCP specification supports, but the Agent SDK will not launch a browser or walk a user through an interactive flow. Your application obtains the access token. The helper `get_access_token_from_oauth_flow` below stands for code that you implement for your OAuth provider.

**2. Send the token as a header.** Place it in the server's `headers` as a bearer token:

```python
access_token = await get_access_token_from_oauth_flow()

options = ClaudeAgentOptions(
    mcp_servers={
        "oauth-api": {
            "type": "http",
            "url": "https://api.example.com/mcp",
            "headers": {"Authorization": f"Bearer {access_token}"},
        }
    },
    allowed_tools=["mcp__oauth-api__*"],
)
```

**3. Permit the tools.** The `allowed_tools` entry `mcp__oauth-api__*` uses a wildcard to cover every tool from the server named `oauth-api`.

**4. Check whether credentials are still missing.** The system init message lists servers in `mcp_servers`, but a server that needs authorization can still appear there as `pending` when the message goes out. Polling `get_mcp_status()` confirms whether the server needs credentials. The TypeScript SDK's counterpart is `mcpServerStatus()`.